Local Claude Code sessions are an example of work that runs only on a user's own computer. According to Anthropic's Claude changelog, work of this kind is not counted in the feature that shows how someone works with Claude each month. That feature, available on the web and in the iPhone and Android apps, is Claude's monthly recap.